**Protocol eras in MCP Inspector edge-case testing**

The protocol era is an MCP Inspector setting for HTTP Model Context Protocol (MCP) servers. `legacy` is the default, and `modern` exercises the 2026-07-28 behavior. Edge-case testing of an HTTP server should cover both eras. Choose the era in Server Settings, through `protocolEra` in the catalog file (the Inspector's writable server list), or at launch with `--protocol-era` for an ad-hoc target. The setting also accepts `auto`.

```bash
mcp-inspector --server-url https://api.example.com/mcp --transport http --protocol-era legacy
mcp-inspector --server-url https://api.example.com/mcp --transport http --protocol-era modern
```